**Silent loss during a disconnect**

If a Model Context Protocol (MCP) client relies on the protocol's existing notifications and drops offline, everything that occurs in the gap is gone, and nothing tells the client that there was a loss. SEP-3415 (created 2026-10-05), the Events extension proposal, traces this to two causes. There is no cursor to resume from, and delivery depends on a live connection, specifically an open `subscriptions/listen` stream.